**I started a Claude Managed Agents session on Amazon Bedrock without any spending limit. Can I put one on now?**

Not on that session. The `budget` body parameter of the beta Update Session endpoint (`POST /anthropic/v1/sessions/{session_id}`) is the session's enforced spend ceiling, and a session created without one can't gain one later. For a session that was created with a budget, you have three options: send an object to replace the budget, send `null` to remove it, or omit the field to keep it. Changes are allowed until the session is terminated. Be careful with removal, because it is one-way: once a budget has been removed, it can't be added back. This body removes an existing budget:

```json
{
  "budget": null
}
```